**Blank page problem: I don't know how to start a CLAUDE.md. Can Claude Code write one?**

Yes. In any project, type:

```
/init
```

Claude explores the codebase and drafts a `CLAUDE.md`, the markdown briefing that Claude Code reads automatically at the start of each session. The draft covers build commands, test commands, an overview of the project's structure, and any conventions Claude detects.

Treat the result as a draft rather than a finished file. Read through it, remove anything inaccurate, and commit it. The whole process takes about five minutes.